`<<'YAML'` at the end of `ant beta:sessions:events send` supplies the request body as a heredoc on stdin, which is one way for Anthropic's `ant` CLI to send the kickoff (first) message to a Claude Managed Agents session (beta):

```sh
ant beta:sessions:events send --session-id "$SID" > /dev/null <<'YAML'
events:
  - type: user.message
    content:
      - type: text
        text: List the files in the repo
YAML
```

The body is an `events:` list. Its entry has `type: user.message` and a `content` list whose item has `type: text` and a `text` value. The `> /dev/null` redirect discards the output of the send command itself.